**Where do I download the "You should know" plugin for Claude Code?**

There's nothing to download. "You should know", which shows short notes about things you may have missed, is one of Claude Code's built-in mods: a plugin that ships inside Claude Code and starts out off. It requires Claude Code v2.1.287 or later. Enable it by entering this at the Claude Code prompt:

```text
/plugin enable cc-plugin-you-should-know@builtin
```

The command works only if the mod is listed in `/plugin`. When it's missing there, `/plugin enable` replies that the plugin isn't installed in this project, or that your organization's policy blocks it.